**Why would a Claude Tag API error response hand me a Slack channel ID?**

Because part of your request worked. A setup request in the Claude Tag API (beta, Claude Enterprise only) has two steps: it sets the channel up, and then it applies the settings. A channel setup error tells you that the first step succeeded and the second didn't, so the response reports the new channel's ID in `error.details.slack_channel_id`.

After `slack_channel_set_up_settings_refused` or `slack_channel_set_up_environment_not_found`, the channel stays set up with nothing stored. Treat `slack_channel_set_up_settings_conflict` (status `409`) differently. An overlapping change might have removed or replaced the channel, so don't rely on the ID in that response.